An integrations engineer at a manufacturer needs Claude to reach a vendor system that issues no static API key. The vendor gave him a private key, a token URL, and issuer and audience values for the OAuth 2.0 JWT bearer flow.

The matching credential type in the Claude Tag API (beta, for Claude Enterprise organizations) is `oauth2_jwt_bearer`. He posts to `/v1/organizations/claude_tag/bundles/$BUNDLE_ID/credentials`, sets `auth.type` to `oauth2_jwt_bearer`, and puts these fields beside it in `auth`: `private_key`, `token_endpoint`, `issuer` and `audience`. He can optionally add `subject`, `scope` and `jwt_lifetime_seconds`. The `private_key` must be sent as a JSON string. Claude can then call the vendor without seeing the key. Anyone who can work with Claude where the bundle applies can have Claude use the credential, so he should request the narrowest access that does the job.